**The Employment Legal plugin for Claude: an overview**

Employment Legal is a plugin in the Claude marketplace, and its listing names five kinds of work. The plugin reviews hires and terminations for risk flags specific to a jurisdiction. It classifies workers against the controlling state test. It tracks leave deadlines before they are missed, runs internal investigations, and drafts policies, adding state supplements where the law differs.

The listing shows the plugin's contents as named components. The skills include `cold-start-interview`, `customize`, `expansion-kickoff`, `expansion-update`, `handbook-updates` and `hiring-review`. Alongside them is `leave-tracker`, which is described as a weekly agent.

Two of the skills show how attention to jurisdiction runs through the plugin. The first, `hiring-review`, examines an offer letter together with any restrictive covenants, and a jurisdiction check is part of that review. The substantive rules it covers include covenant enforceability, pay transparency, salary-history limits and exemption criteria.

The second, `expansion-kickoff`, looks beyond the places where an employer already has staff and begins international expansion planning for a new country. It gathers intake and runs what the listing calls "EOR vs. entity framing", where EOR stands for employer of record. It also drafts cross-functional questions and surfaces flags specific to the country under consideration.